**Do MCP tool calls in a Claude Code plugin command always have to run one after another?**

They don't. The tool-usage guide in the mcp-integration skill of Anthropic's plugin-dev toolkit says that when MCP (Model Context Protocol) tools don't depend on each other, they should be called in parallel, and it states that Claude handles this automatically. The advice applies only to independent tools. In the guide's example a command fetches a project, users and tags at once, waits for all calls to complete, and then combines the results:

```markdown
Steps:
1. Make parallel calls (Claude handles this automatically):
   - mcp__plugin_api_server__get_project
   - mcp__plugin_api_server__get_users
   - mcp__plugin_api_server__get_tags
2. Wait for all to complete
3. Combine results
```